`axt-verify`, the tool for verifying the Access Transparency log (beta), checks checkpoint signatures from the keys built into the release being run. Every release ships with its keys inside and never reads a key from the API. For that reason, people who run `axt-verify` have nothing to do when an ML-DSA-65 signature joins the ECDSA signature on checkpoints served from February 5, 2027.